**Briefing: the EUDR compliance plugin in the Claude marketplace**

EUDR compliance is a plugin listed in the Claude marketplace at claude.com/marketplace/plugins/eudr-compliance. The name refers to the EU Deforestation Regulation, abbreviated EUDR. According to its listing, the plugin does three jobs:

1. It checks farm plots for forest loss that occurred after the regulation's cut-off.
2. It finds the Article 9 information that is missing, supplier by supplier.
3. It prepares a signed Annex II Due Diligence Statement.

The listing follows this description with a warning that some of the plugin's tools "do more than read." Two of the effects it names concern links that the plugin creates.

The first link comes from preparing a Due Diligence Statement. That action spends credits, and it also publishes a share link that lasts 7 days. A user who asks for a statement therefore gets a cost and a published link along with the document.

The second link comes from a supplier request. Making such a request creates a link, and the person holding that link is able to submit data. The listing attaches this ability to the link's "holder."

The two links are described in different terms. The statement's link is a share link with a stated duration of 7 days, while the supplier request's link is defined by what it permits, which is data submission.